**Code review: seeding script for a reporting agent's memory store**

This Python SDK script prepares a Claude Managed Agents memory store (beta), a set of text documents that an agent keeps across sessions. The submitted version:

```python
store = client.beta.memory_stores.create(
    name="User Preferences",
    description="stuff",
)
client.beta.memory_stores.memories.create(
    store.id,
    path="/everything.md",
    content=all_team_notes,  # every note the team has, joined into one string
)
```

**Comment 1: the description is too vague.** The `description` goes to the agent and tells it what the store holds. "stuff" gives it nothing to act on. Use something like "Per-user preferences and project context."

**Comment 2: one giant file is the wrong shape.** A single memory is capped at 100 kB (about 25k tokens), while a store can take as many as 10,000 memories. Prefer many small, focused files:

```python
client.beta.memory_stores.memories.create(
    store.id,
    path="/formatting_standards.md",
    content="All reports use GAAP formatting. Dates are ISO-8601...",
)
```

Seeding itself is optional, but pre-loading reference material before any agent runs suits this use.

**Comment 3: save `store.id`.** The `memstore_...` value is needed to attach the store to a session, and the script currently discards it.

**Comment 4: check the agent definition.** The agent that will use this store must have the agent toolset enabled at creation, since reading and writing the mounted store requires it.

**Comment 5: history comes built in.** Each change to a memory produces an immutable memory version. That gives an audit trail and point-in-time recovery for everything the agent writes.